While testing a recipe-costing agent for a restaurant group, a developer freezes the supplier price server on purpose. She has read that hung calls can last over five minutes, yet her agent receives an error after roughly sixty seconds, and she wants to know what cut it short.

Her Claude Managed Agents self-hosted worker (beta) is written with the TypeScript SDK, and the price server is a wrapped MCP server reached through an MCP client on which she set no timeout. For TypeScript, the backstop is the MCP SDK's default request timeout, which fires after about a minute and turns the hung call into an error tool result. The 325-second figure she remembered is the worker's tool call limit, the backstop in Python and Go.

If about a minute is too long for a price lookup, she sets her own timeout on the MCP client.